# Annotated script: opening an organization-wide admin session with `ant`

These four commands prepare a terminal for calls to the Workload Identity Federation endpoints of the Claude Admin API. They need the latest version of the `ant` CLI and a shell reserved for administration, which is also where the later requests run.

```bash
ant profile list
unset ANTHROPIC_API_KEY
ant auth login --profile admin --admin
export ANTHROPIC_AUTH_TOKEN=$(ant auth print-credentials \
  --profile admin --access-token)
```

**`ant profile list`** prints your profiles, with an asterisk beside the active one. Write that name down, because the login is about to replace it.

**`unset ANTHROPIC_API_KEY`** removes a competing credential. As long as the variable has a value, the SDK and the CLI authenticate with the key and leave the token unused.

**`ant auth login --profile admin --admin`** requests the usual scopes plus `org:admin`. That turns a sign-in limited to one workspace into one that can change things across the organization. It has a side effect beyond this window: `admin` becomes the CLI's active profile in your other shells too. Clients there that follow the active profile, such as `ant` itself, can run as an admin until you switch back.

**The `export` command** places the access token in `ANTHROPIC_AUTH_TOKEN`. From then on, the SDK and the CLI in this shell send it on every call, whichever profile is active.

## During the session

Interactive tokens are short-lived. A 401 response calls for rerunning the `export` command first. If 401s continue, repeat the same `ant auth login` command and then export again.

## Afterward

When the admin work is complete, undo what the sign-in commands changed, including the active profile that you noted at the start.